A person who has typed personal details into an AI and then wondered how much the AI really knows as a result can get an answer in about five minutes. Claude Academy covers that question in a short video. The tutorial runs 5 minutes and is titled "What does AI know about me?"